**Decision guide: will brand discovery run with these connections?**

Before searching for brand materials, the `/brand-voice:discover-brand` command in the Brand Voice plugin for Claude Cowork has Claude validate which platforms the user has connected. Four questions decide the response.

**Is anything connected at all?** If not, Claude is told to list what can be connected. The plugin supports MCP servers, its connections to outside platforms, for Notion, Atlassian Confluence, Box, Figma, Gong, Granola and Microsoft 365. Google Drive and Slack are available as native Claude integrations.

**Is there a document platform?** Notion, Confluence, Google Drive, Box and Microsoft 365 count as document platforms, while Slack, Gong, Granola and Figma are supplementary. With only supplementary platforms connected, Claude is to stop and say: "You don't have any document storage platforms connected. Brand guidelines and style guides almost always live on Google Drive, SharePoint, Notion, Confluence, or Box. Please connect at least one before running discovery."

**Is there primary file storage?** This narrower group is Google Drive, Microsoft 365 and Box. If none is connected, discovery continues with a warning: "None of your primary file storage platforms are connected. Brand documents frequently live on these. Discovery will proceed but results may have significant gaps."

**Is only one platform connected?** The warning in that case reads: "Discovery works best with 2+ platforms for cross-source validation. Results from a single platform will have lower confidence scores."